Garrett Serviss, VP of Marketing at bolt.new, commented on Claude Opus 4.6 in Anthropic's February 9, 2026 article about early access testing. He said the model diagnosed bugs on the first try that bolt.new had failed to fix across five-plus attempts with previous models. His summary of the change was that "the jump in reasoning depth is real."